"What availability number sits behind our reserved AI capacity?" asks the product manager of a help desk tool, who is drafting reliability notes for the sales team. The company holds an existing Priority Tier commitment, under which the Claude API prioritizes its requests over all others. Priority Tier targets 99.5 percent uptime, supported by prioritized computational resources. The notes should describe the figure as a target and should state its scope. It belongs to Priority Tier, and traffic beyond the committed input or output tokens per minute is served at standard tier, which offers best-effort availability. To see how much ticket-drafting traffic lands in each tier, the engineers can log `usage.service_tier` from every Messages API response. The notes also need an expiry: service tiers are legacy, commitments are no longer sold, and access lasts through the contract end date.